**Install links for plugins in the Claude Code VS Code extension**

A plugin author, or a teammate who has found a useful plugin, often wants to point another person at one plugin without walking them through menus. The Claude Code extension for VS Code handles this with a URL, `vscode://anthropic.claude-code/install-plugin`. Give someone that URL with the right query parameters, and it takes them directly to installing the plugin it names.

A marketplace is the place that lists plugins by name. The following link targets `code-review`, a plugin in Anthropic's official marketplace:

```text
vscode://anthropic.claude-code/install-plugin?plugin=code-review&marketplace=anthropics/claude-plugins-official
```

To share a different plugin, swap in that plugin's own `plugin` and `marketplace` values. The `plugin` parameter cannot be left out, and its value is the plugin's name as the marketplace lists it.

Three things happen when the recipient opens the link:

1. VS Code launches, or comes into focus if it is already running.
2. The Claude Code chat panel opens.
3. The plugins dialog opens at the scope choice for the named plugin.

The link stops there. The plugin is installed only after the recipient picks a scope, so opening the URL alone installs nothing.

One extra prompt appears for some recipients. If their Claude Code does not yet have the plugin's marketplace configured, the dialog asks them to add that marketplace before anything else. An author can therefore send a link for a marketplace the recipient has never set up, and the dialog raises the missing marketplace itself.